The `id_In` argument of the TRES Finance `assetBalance` query takes `[String]`, not `[ID]`, according to the schema notes of the tres-recon-gaps skill in the TRES Finance plugin for Claude Code. The same notes list Platform enum values that include `ETHEREUM`, `BASE`, `ARBITRUM`, `OPTIMISM`, `POLYGON`, `AVAX`, `AVALANCHE_P_CHAIN` and `MANTRA`, among others.

```graphql
assetBalance(id_In: [String])
```